**I've been logging food in Alma, the AI nutrition coach, for a while now. If I hook it up to Claude, I assume only my list of meals carries over. Is that right?**

No, more than the meal list carries over. Alma's listing in the Claude marketplace says that connecting Alma to Claude brings your full nutrition context into Claude conversations. It names four parts of that context: meals logged, nutrient gaps, Alma Score trends, and coaching history. So by the listing's account, logged meals are one of four kinds of information that come with you, alongside the gaps in your nutrient intake, how your Alma Score has moved, and the coaching you have already received.